**Changing thinking depth mid-conversation while keeping cache hits**

An application on Claude Fable 5.2 may want deeper thinking for one hard turn of a long conversation without losing its prompt cache hits. Sending a different `output_config.effort` value on the next Messages API request is the approach to avoid. Leave that field as it is and carry the effort change in a `role: "system"` message. This mechanism is called per-message effort. It is in beta, and it applies only where your platform offers it.